**Q: We use Claude Platform on AWS and might add Microsoft Foundry later. To offer customers ZDR on Covered Models, do I make one API key per workspace like direct Claude Console users can?**

On Claude Platform on AWS you still use separate workspaces for eligible customers, all other customers, and internal usage, but you specify the workspace on each request instead of creating a key for each one. Claude Models on Google Cloud (Anthropic managed) works the same way. For Microsoft Foundry, ask your Anthropic account team how to separate the traffic. On any of these cloud platforms, contact the account team before accepting the terms, and wait for confirmation that zero data retention (ZDR) is on before moving eligible traffic. These steps apply to Legacy ZDR.